**Reusable Atlas retrieval blocks for Claude Managed Agents**

Developers who need a Claude Managed Agent to retrieve data from MongoDB Atlas can borrow ready patterns instead of starting from nothing. Vector search and full-text search are two of them; reciprocal rank fusion and `$graphLookup` complete the set of four. All four are offered as building blocks meant to be lifted out, in the June 2026 Claude Cookbook recipe titled "Fraud Review Agent with MongoDB Atlas and Claude Managed Agents".